# Decision guide: `"drop_block"` or removing thinking blocks yourself

A conversation with a Claude model that has preserved thinking, for example `claude-opus-5-6`, can stall on the 400 error "The block is bound to a different conversation". It means a thinking block failed the prefix check, typically because earlier content changed. You can let the Messages API drop the invalid blocks, or you can edit the history.

**The API route** is to set `thinking.block_binding.prefix_mismatch_behavior` to `"drop_block"` with `type` set to `"adaptive"`, and to send the beta header `thinking-binding-controls-2026-08-01`. Manual removal is the right choice in three situations:

| Situation | Reason to remove by hand |
|---|---|
| You can't send the setting | `"drop_block"` is out of reach. |
| You took out a secret, personal data or injected text | `"drop_block"` doesn't delete the thinking from your stored history. |
| Thinking is off (`"disabled"` or `"between_tools"`) | `"drop_block"` requires `"adaptive"`, which would enable thinking and add output tokens. |

**The manual route** starts at the block named in the error. Take out that block and all `thinking` and `redacted_thinking` blocks that follow it. Removing just one leads to the same error about the next invalid block. If the history has `role: "system"` messages or two same-role messages in a row, take out every block of those two types. All other blocks stay, the request goes out again, and the removed blocks are never restored.

**Leaving the API route later** also involves an edit. Delete the blocks that `"drop_block"` has been dropping, which the `input_transformations` array lists, and retain the thinking Claude has produced since. Provided nothing else has changed, the conversation passes the check with `"error"`, the setting that turns a failure into a 400.